Projects added to Claude from the Claude Science desktop app, through claude.ai/move-claude-science, can be shared like any other project on Team and Enterprise plans: open the project and select **Share**. Review the project's files first, since teammates can see them. Those files include your chats' titles, code, and outputs, as well as any chats or project memories that came over as files.